An engineering operations analyst works at a company that accesses Claude Code as a Claude Console (API) organization. Each week she assembles a per-developer summary by hand for her managers, and she would like both a quick view and something she can automate.

Two tools cover this. The Console dashboard shows spend and lines accepted for each member, which is enough for a glance before a meeting. For automation, the Claude Code Analytics API returns daily per-user metrics programmatically. It is called with an Admin API key, so she needs one for her scheduled job.

One department runs Claude Code through Amazon Bedrock, and its usage won't show up in either tool. Claude Code doesn't send metrics from a cloud provider back to Anthropic, so the analytics dashboards and the Claude Code Analytics API don't cover that usage.